Three things happen in one of Claude's turns in a wedding-venue planner: it checks a date, starts a slow floor-plan job and asks to pause until that job is done. The developer answers the first two, ignores the pause, and puts a friendly note at the top of the reply. The Messages API returns a 400: `` `tool_use` ids were found without `tool_result` blocks immediately after ``.

Each habit is enough to cause it. The error appears when a call has no result in the message right after Claude's response, and also when other content sits ahead of the result. The pause is a call to the wait tool (named `wait`, part of async tools), and it needs an answer like any other. The next message must therefore open with a `tool_result` for all three calls, with the note placed after them.